**Backtick count rule for fenced eval inputs**

The backtick count rule governs how input text is wrapped in a markdown review file for a Claude app's eval: the fence must be longer than any run of backticks within the text. A case whose longest run is three needs at least four:

`````markdown
````
Why does this fail?
```
print(x
```
````
`````

With the longer fence, the inner backtick lines stay part of the case and cannot close the block.